**L1 Metrics in the metrics-review Skill**

The metrics-review skill, part of the product-management plugin in Anthropic's knowledge-work-plugins GitHub repository, defines L1 metrics, or health indicators, as the 5-7 metrics that together give a complete picture of product health. They map to six stages of the user lifecycle, each with its own question.

*Acquisition* asks whether new users are finding the product. It covers new signups or trial starts (volume and trend), signup conversion rate from visitors to signups, channel mix, and cost per acquisition for paid channels.

*Activation* asks whether new users reach the value moment. Activation rate is the percentage of new users who complete the key action that predicts retention. Time to activate, setup completion rate and first value moment complete the group.

*Engagement* asks whether active users are getting value. Its measures are daily, weekly and monthly active users (DAU, WAU, MAU), the DAU/MAU ratio called stickiness, core action frequency, session depth and feature adoption.

*Retention* asks whether users come back. It includes D1, D7 and D30 retention (the share returning after 1, 7 and 30 days), cohort retention curves, churn rate (percentage of users or revenue lost per period) and resurrection rate (percentage of churned users who return).

*Monetization* asks whether value translates to revenue. The skill lists free-to-paid conversion rate for freemium products, monthly or annual recurring revenue (MRR, ARR), average revenue per user or account (ARPU, ARPA), expansion revenue from existing customers, and net revenue retention, which includes expansion and contraction.

*Satisfaction* asks how users feel about the product, through Net Promoter Score (NPS), Customer Satisfaction Score (CSAT), support ticket volume and resolution time, and app store ratings and review sentiment.